Two engineers at a veterinary clinic software company disagree. Their assistant sends Claude a long handbook of treatment protocols on every turn, and lately the prompt cache keeps missing. One blames the tool definitions, while the other suspects the chat history. They have been reverting commits one at a time to find out.

Cache diagnostics, a stable feature on the Claude API and on Claude Models on Google Cloud (Anthropic managed), settles this kind of argument. It compares two consecutive requests and reports where the prompt prefix, meaning the beginning of the prompt, diverged: the model, the system prompt, the tools, or the message history. The team includes a `diagnostics` object on every request and passes the previous response's `id` as `diagnostics.previous_message_id`. The response then describes the first point of divergence, and the engineers can fix that root cause without further guessing.